**Adding information mid-task without losing the prompt cache**

Prompt caching in the Claude API depends on a matching prefix: a later request benefits only while its opening content still matches what was sent before. An agent loop that wants to tell the model something new, such as how long it has been running, therefore has to add content rather than edit it.

Take the elapsed-time clock, a short statement of how much time has passed, shown against the time limit if the task has one. It belongs after the newest user message. Updating a clock that sits in earlier content would alter the prefix and break the match. The best vehicle is a new message, and specifically a mid-conversation system message on models that accept one. Where the model does not, the clock is written at the end of the newest user message. The conversation then accumulates old clocks from earlier turns, and each one stays exactly as it was sent.

The same placement serves the last-call message, the notice that tells the model its next call is the final one before the application's cap on calls. It goes in as a new message or, in the in-message form, at the end of every tool result in that turn. Some models read harness text inside or straight after a tool result as a possible prompt injection, so check the target model's migration guidance before using either signal.

A task budget, the token allowance shared across all requests of the loop, has its own cache rule: changing it during a task invalidates the cache. Its starting value deserves care for a second reason, because an overly tight budget can lead the model to stop early or scale the task down.